**Cleaning up after an on-demand runner exits**

Once a Claude Code on-demand runner exits, remove the workload that the `spawn-runner` hook created for it in your self-hosted environment (public beta for Team and Enterprise). A leftover workload is what blocks re-opened sessions when a hook names workloads by session ID. If the runner ran on a VM, have the VM's start script delete the machine afterwards. If it ran as a Kubernetes Job, set `ttlSecondsAfterFinished` on the Job.